View-only access for people signed in to Claude is what the "Anyone with the link" setting gives in Claude Sheets, the beta spreadsheet inside Claude. For someone to change cells together with you and Claude, share the sheet with them at "Can edit" access. A new sheet is private to its creator until they open it and click "Share." People outside your organization can't add comments, and some other options are unavailable to them as well. Claude Sheets is offered on Pro, Max, Ultra, Team, and Enterprise plans.